# Review notes: Claude Code rules for a team on Windows with Git Bash

A teammate proposes this configuration for Claude Code on Windows machines that have Git Bash installed. The team wants Claude to keep using the PowerShell tool, a preview feature that runs PowerShell commands natively.

```text
allow rule:    Edit(notebooks/**)
deny rule:     Bash(git push *)
hook matcher:  Bash
```

**The allow rule is correct.** NotebookEdit, the tool that changes Jupyter notebook cells, uses the `Edit(...)` path format for permissions. This rule covers its calls on files in `notebooks`.

**The deny rule has a silent side effect.** On Windows with Git Bash, denying Bash in a settings file or with `--disallowedTools` also turns the PowerShell tool off for the session. A `Bash` rule doesn't restrict PowerShell, which has its own permission rules, so leaving the tool on could let Claude run the denied command there. This scoped rule turns off only PowerShell, and no warning appears. A bare `Bash` rule would be more drastic: it turns off both shell tools and leaves Claude with none.

Two fixes keep PowerShell on. One is setting `CLAUDE_CODE_USE_POWERSHELL_TOOL=1` in the environment or a settings file's `env` block. The other is adding a scoped `PowerShell` rule to a settings file. The second suits this team, since the Bash rule alone wouldn't stop a push issued from PowerShell.

**The hook matcher is too narrow.** A hook that inspects shell commands should match both tools.

```text
allow rule:    Edit(notebooks/**)
deny rule:     Bash(git push *)
deny rule:     PowerShell(git push *)
hook matcher:  Bash|PowerShell
```